Subtitle files are all that a film festival's cleanup agent ever touches, so its developer sees no reason for it to browse, and she isn't sure where approval behavior is configured either.

Both settings belong to the built-in `agent_toolset_20260401` entry of a Claude Managed Agents agent. The permission policy goes in `default_config`, and `configs` switches off individual tools by name. In Python:

```python
agent = client.beta.agents.create(
    name="Subtitle Cleaner",
    model="claude-opus-5-6",
    tools=[
        {
            "type": "agent_toolset_20260401",
            "default_config": {"permission_policy": {"type": "auto"}},
            "configs": [
                {"name": "web_fetch", "enabled": False},
                {"name": "web_search", "enabled": False},
            ],
        },
    ],
)
```

The two web tools should be enabled only when the job as described needs the web, and general-purpose or open-ended jobs leave them off. With `auto`, a tool call can pause until the application answers it. Unattended runs answer `deny`, and answering `allow` to every paused call is never right.